`cosign verify` checks a signature, and `cosign verify-attestation --type slsaprovenance1` checks provenance. For a Claude Enterprise MCP tunnel release, run both with cosign 3 or later on the Helm chart and both images, using the same identity and issuer flags. This script prints a `Verified` line for each artifact that passes:

```bash
(
  set -- \
    --certificate-identity-regexp '^https://github\.com/anthropics/(mcp-gateway|tunnel)/\.github/workflows/publish\.yml@refs/heads/main$' \
    --certificate-oidc-issuer https://token.actions.githubusercontent.com
  for REF in \
    us-docker.pkg.dev/anthropic-public-registry/charts/tunnel@<chart-digest> \
    us-docker.pkg.dev/anthropic-public-registry/images/tunnel-gateway@<gateway-digest> \
    us-docker.pkg.dev/anthropic-public-registry/images/tunnel-client@<client-digest>
  do
    cosign verify "$@" "$REF" > /dev/null &&
      cosign verify-attestation --type slsaprovenance1 "$@" "$REF" > /dev/null &&
      echo "Verified $REF" || exit 1
  done
)
```